# One conversation, three turns: Inference hooks at 50% rollout

This walkthrough follows a member of a Claude Enterprise organization whose Owner has set up Inference hooks, which hold traffic for a verdict from the organization's AI security server.

**Setup.** The Owner set **Requests inspected (%)** under **Rollout** to 50 while the server is being brought up; 0 would mean no inspection and 100 full inspection. **Mode** is **Block the request**, changed from the **Allow the request** default. On turning on **Enforce verdicts**, the Owner confirmed a dialog restating that choice. **Validate tool calls** kept its default of on; it would have had no effect with **Enforce verdicts** off.

**Turn 1 is sampled.** The request rolls once, and the result holds for the entire turn. The server allows the prompt. Claude's response includes a tool call, which goes to the server and waits for its verdict before running.

**Turn 2 is not sampled.** It proceeds without inspection. **Block the request** doesn't apply, since unsampled requests and files skip inspection under any failure handling. The conversation is now partially inspected.

**Turn 3 is sampled, but the server is slow.** **Prompt verdict timeout (ms)** is at its 5,000ms default, and the complete exchange takes longer. The late verdict counts as an unreachable server, so inference stops. Files have their own **File verdict timeout (ms)**, defaulting to 10,000ms; both timeouts range from 1 to 10,000ms.

Had the Owner chosen **Shadow mode** before enforcing, the server would have returned verdicts on sampled traffic with no one blocked. Turning **Enforce verdicts** off would stop all checks and keep the settings.